**Getting data into your app from an MCP server**

If the need behind a piece of your Model Context Protocol (MCP) server is that your application has to receive data, for example a set of documents to show on screen, then the app is the party being served. MCP's three core server primitives are tools, resources and prompts, and the guideline for this need points to resources, because the application's code is what controls them.